An organization's MCPJam credits, or the provider keys it has configured, are what an evaluation run draws on when Claude launches it. Someone who asks Claude to start a run to test an MCP (Model Context Protocol) server is therefore consuming one of those two resources. This condition applies to the MCPJam connector, the Claude marketplace listing that connects Claude to MCPJam projects.